**Test plan: verifying an existing client against Claude Managed Agents async tools**

*Scope.* This plan checks whether a client written for ordinary Claude Managed Agents sessions still works when async tools (beta, select models) let the agent continue while tool calls run.

*Setup.* Create a session on a supported model such as Claude Haiku 5.5. Send the beta header `managed-agents-2026-04-01` and add this field to the creation request:

```json
{"async_tools": {"type": "enabled"}}
```

The field affects that session alone, so create a second session without it as a control.

*Test 1: event types.* Run the same tool call in both sessions. Expect the same types of events from the call in each.

*Test 2: no script events.* With async tools, the agent calls tools through scripts that it writes. Confirm that the client does not depend on seeing them, since no event exposes a script or what it outputs.

*Test 3: interleaving.* Start a slow call, then send a message. Events from the agent's other work may appear after the call and before its result. The client passes if it still attaches the result to the right call.

*Test 4: timely answers.* Trigger a call that *waits on you*, which means it needs a confirmation or a result from your application. The client must answer it when its event arrives. A client that postpones the answer needs an update.

*Test 5: self-hosted sandbox.* If you use one, repeat test 4 with a call that needs something from your worker. That call waits on you as well.

*Test 6: bookkeeping.* A call is *open* until it has a result. Check that the client clears a call from its pending list only at that point.